A museum's ticketing tools work again through its Claude Enterprise MCP tunnel. The install switched to the certificate authority (CA) that setup added, and the tool call test passed. During the repair, the engineer requested two setup tokens, the credentials used to run setup, and left one in the Kubernetes cluster.

Finishing the switch includes cleaning these up. An Owner opens the tunnel's page from **Organization settings > Tunnels** in claude.ai and, under **Setup tokens**, revokes each token obtained for this install unless it's already revoked. On Helm, also delete any `tunnel-setup` Secret:

```bash
kubectl -n mcp-tunnel delete secret tunnel-setup --ignore-not-found
```

Docker Compose setup prompts for the token, so there is no such Secret to delete. With a research preview tunnel in claude.ai, these steps apply on release 3.0.0 or later.